"Only Anthropic can reach it, so why check signatures?" asked a developer at a podcast hosting startup, after putting a firewall in front of the service that reviews employees' Claude requests.

That service is an AI security server for Inference hooks (Claude Enterprise only). Anthropic's requests to it originate from `160.79.104.0/21` or `153.61.216.0/21`, and allowing just those blocks does shrink the server's exposure. The blocks also carry Anthropic egress traffic that has nothing to do with Inference hooks, though, so a matching source address doesn't establish that a request is a hook delivery. The server still has to verify the `webhook-signature` header.

The choice of list matters as well. Both blocks are part of Anthropic's published outbound IP ranges. The inbound ranges appear on the same page but don't cover all of them, so they are the wrong ones to allowlist.